A tax software team moved its deductions specialist into the main agent and tried a fix, and the scores remain below where they were. The engineering manager asks whether to keep pushing. Anthropic's single-agent-loop-kit does not assume that a single loop always wins. When a fold, the replacement of a subagent by a skill and tools in the main agent, is still worse, the kit recommends reverting it, keeping the subagent, and changing that subagent's verdict to `as-tool`. The kit's general approach is to keep the subagents that earn their own context and call them as tools. It also says to write down which tasks the fold lost on, because that record is useful to whoever tries again after a model upgrade. This is a recommendation made at the check-in, and the person makes the call.